A freelancer quoting a fixed price for modernizing a yoga studio's class-newsletter writer counts a dozen places where the code adds custom HTTP headers to Claude API requests. She wonders whether every one has to be rewritten for the `anthropic` Python SDK 1.x.

Usually none of them does. Version 1.x merges `default_headers`, `extra_headers`, `with_options(default_headers=...)` and `ANTHROPIC_CUSTOM_HEADERS` case-insensitively, and most projects coming from 0.x have nothing to edit as a result. She scans the dozen places for two patterns and fixes only those:

- One header name written in two casings where the code relied on both lines being sent. Only the later entry survives, so a single comma-joined value takes their place.
- A `bytes` header value, which now raises and needs `.decode()`.

Headers matching neither pattern stay untouched.